**Could I build a usage dashboard by parsing the Sealed Safety Data in our S3 bucket? And what's in there, just prompts?**

Parsing it won't work. Sealed Safety Data is encrypted in Anthropic's format, and your team can't read it even when it sits in your own bucket, as it does with Enterprise Frontier Safeguards (EFS, in beta). Owning the storage doesn't make the contents readable.

It holds more than prompts: Sealed Safety Data consists of prompts, responses, and model reasoning. The item meant for your team to read is a Transcript, a readable copy of a prompt and response. Leave the bucket's contents as they are. The only thing that you may write there is your team's response files, if the bucket receives Safety Cases.